When a user chooses an export file to import, Claude Desktop on third-party (3P) unzips it, and the destination is a folder named `import-bundles` inside the user's application-data directory. That folder may be unusable, for example when the user's account has no way to open it. Pausing briefly and selecting the file once more is the first response, and a repeat goes to an administrator. The import wizard reports the condition as **Couldn’t unpack this export**, with the code `UNPACK_FOLDER_BLOCKED` beneath it.